**`"omitted"` and `"summarized"` as model defaults for thinking text**

`"omitted"` is the `thinking.display` value that the Claude API applies when a request leaves `display` unset on Claude Fable 5.2, 5.1 and 5, Mythos 5.2, 5.1, 5 and Preview, Opus 5.6, 5.5, 5, 4.8 and 4.7, Sonnet 5.6, 5.5 and 5, and Haiku 5.5. It returns thinking blocks with empty text. `"summarized"`, which fills the blocks with summary text, is the default on Claude Opus 4.6, Sonnet 4.6, Opus 4.5 and Haiku 4.5.